**Two small Go questions about Claude's tool runner: how is the opening prompt built, and what arguments does my tool function get?**

In the Go SDK's beta tool runner, the opening prompt is a text block wrapped in a user message, placed in the `Messages` field of `BetaMessageNewParams`:

```go
Messages: []anthropic.BetaMessageParam{
	anthropic.NewBetaUserMessage(anthropic.NewBetaTextBlock(
		"Search for information about the climate of San Francisco",
	)),
},
```

Your tool function, called the handler, receives two arguments: a context and a typed input.

```go
func(ctx context.Context, input SearchDocumentsInput) (anthropic.BetaToolResultBlockParamContentUnion, error)
```

`SearchDocumentsInput` is the input type for this example's search tool. Because the value arrives typed, the handler reads its fields directly, for example `input.Query`. Note the `Beta` in the message helper and slice type names.